The **Settings** tab of an OAuth app in the Claude Console shows the **ID token signing algorithm**, and hand-written verification for Sign in with Claude (beta) treats that value as the only allowed `alg`. If the tab says ES256 and a token's header says something else, the token is rejected. One exception applies: during an algorithm switch, ES256 and RS256 are both accepted.